**Plugin use with Cowork's features inside claude.ai chat**

When members turn on Chat and Cowork unified, which brings Cowork's features into claude.ai chat, the plugin use recorded during that time has its own metrics object. A parser should expect two gaps. Where the feature isn't available, the object is left out of the response altogether. In date-range requests (those using `starting_date`), a count that can't be computed is null. The object is `chat_cowork_unified_metrics`, on rows from the Claude API's beta Get Plugin Usage endpoint, `GET /v1/organizations/analytics/plugins`.